**Is an "External Storage" my S3 bucket?**

*The Admin API calls for Enterprise Frontier Safeguards keep using the term External Storage. I've been reading it as another name for the bucket. Is that right?*

They are two different things. An External Storage is the record that Anthropic keeps of your bucket. The bucket itself is a resource that you create in your own cloud account, such as an Amazon S3 bucket, together with its encryption key and the roles that give Anthropic access. The term appears in the Admin API for customer-owned storage, the Enterprise Frontier Safeguards (beta) feature that places a workspace's Sealed Safety Data in your bucket. When you see External Storage in a request, read it as Anthropic's entry describing your bucket.